`metadata.user_id` is an optional field on a Claude Messages API request that identifies the individual person the request comes from. It supplements the user profile ID, because a company's user profile stands for the whole company and not for any one person. Set it when you can identify that person. The field sits in the request's own `metadata` object, which is separate from the `metadata` field on the user profile.